PNG and JPEG are the formats that every icon-rendering Model Context Protocol (MCP) client MUST support in the 2026-07-28 schema: `image/png` and `image/jpeg`, along with `image/jpg`. Support for WebP (`image/webp`) and SVG (`image/svg+xml`) is a SHOULD, and SVG, though scalable, needs security precautions. These requirements bind only clients that support rendering icons. A server that wants pictures shown for a tool in a user interface lists sized `Icon` objects in the optional `icons` field of the `Tool` definition.